Compatibility guards are the three measures listed in step 6 of the SDK Upgrade Workflow, a reference in the partner-built Zoom plugin for Claude that covers upgrading Zoom SDK integrations. Renamed or deprecated calls are wrapped behind adapters. Temporary compatibility mappings are kept for payload changes. Feature flags are added for behavior toggles when they are needed.